Amara, a data engineer, compares the request counts in her usage report with the calls logged by her company's gateway, and the rows that have no product name refuse to line up. The cause is in how the Claude API's Get Token Usage By Dimension endpoint (`GET /v1/organizations/analytics/usage`) defines `usage.requests`. Normally the field is the number of API requests in the row's scope. For sandbox or code-execution events, it counts execution spans rather than HTTP requests, and those rows surface with `product: null`. Amara should not expect those counts to match HTTP logs. The field's type is number or null, so her pipeline also has to accept a missing count.

The endpoint is in beta and requires an API key with the `read:analytics` scope or an Admin API key. Requests from organizations with HIPAA readiness enabled return a 400 error.